**Quick comparison, please: declaring a custom tool and spotting Claude's calls to it, Messages API versus Managed Agents.**

| | Claude Messages API | Claude Managed Agents |
| --- | --- | --- |
| Where the tool is declared | In the request's `tools` | On the agent, with `type` `"custom"` |
| How a call shows up | A `tool_use` block in the response | An `agent.custom_tool_use` event |

A custom tool is one that you define yourself. In the Messages API, its entry in the top-level `tools` parameter has a `name`, a `description` and an `input_schema`, and you read Claude's calls out of the response content. Managed Agents attaches the declaration to the agent instead, so your code watches for events. Results differ too: `tool_result` blocks in the Messages API, and `user.custom_tool_result` events for allowed calls in Managed Agents.